Restating what a worksheet says, when naming its tasks would do, is the most common reason a social studies teacher plan runs past its 3-page cap. A compact entry lists items, as in "Source A read (annotation guide), Sourcing organizer, Claim paragraph," and does not repeat their text. The diagnosis comes from the social studies reference in Anthropic's `k12-lesson-differentiation` skill, which traces the overrun to the plan's Worksheet tasks line.